**`<code>` tags in the Opus prompt**

`<code>` tags mark the model-written program in the Claude Cookbook recipe "Using Haiku as a sub-agent" (published March 13, 2024). A single prompt asks Claude Opus 5.5 to answer the question and to generate Python code using matplotlib, adding "Enclose the code within `<code>` tags." The recipe's `extract_code_and_response` function later finds the opening and closing tags and returns the code apart from the prose.

```python
matplotlib_code, non_code_response = extract_code_and_response(generated_response)
if matplotlib_code:
    exec(matplotlib_code)
```

Here `generated_response` is the text Opus returned. The `exec` call is for demonstration only; in production, model-written code should run in a sandboxed environment.